A woman who sells ceramics from a market stall and a small web shop is planning a monthly pottery box for regular customers. She already dreads signing up with one company for the stall, another for the website and a third for recurring charges, and she wonders whether anything she can connect to Claude spans all three.

Mollie is listed as a plugin in the Claude marketplace on claude.com, at `https://claude.com/marketplace/plugins/mollie`. The listing describes Mollie as covering online and in-person payments, subscriptions, funding, reconciliation and fraud prevention, "so growth never means more providers." That description is the listing's own claim, and it names her three needs directly: in-person payments for the stall, online payments for the shop and subscriptions for the monthly box. To connect it, she opens the Mollie page in the marketplace and selects "Add to Claude," which opens in a new tab.